A `handoff_request` is how the Earnings Reviewer managed-agent template, in Anthropic's `anthropics/financial-services` repository, passes work to another agent. The documented case is rebuilding a DCF (discounted cash flow model) after earnings have changed the thesis. Earnings Reviewer emits the `handoff_request` for `model-builder`, and the script `scripts/orchestrate.py` routes it as a new steering event.